# Troubleshooting Access to Claude Managed Agents

When Claude Managed Agents (Anthropic's managed agent harness, in beta) or one of its features is out of reach, compare your setup against the requirements below.

**"Do we have to be accepted into the beta first?"** No application is needed for cloud sandboxes or for self-hosted sandboxes. The starting requirements are credentials, either for the Claude API or for a cloud platform offering Managed Agents, and a beta header on every request to a Managed Agents endpoint. The organization condition described below also has to hold.

**"The `ant` CLI works, but our hand-written HTTP client does not."** Look at the request headers. The `ant` CLI and the SDK set the beta header automatically, while raw HTTP code must send it explicitly:

```http
anthropic-beta: managed-agents-2026-04-01
```

If the header is already present, read the documentation page of the feature being called. Where that page gives different header instructions, those instructions win.

**"Credentials and header are right, and we still cannot use sandboxes."** Find out whether the organization has HIPAA readiness enabled. Both cloud and self-hosted sandboxes require an organization without it, so switching sandbox type does not remove the condition.

**"Sessions run, but MCP tunnels or dreaming are not enabled."** These two features sit in a research preview that is more limited than the general beta. Sending the beta header is not enough to enable them. Request access through the form at https://claude.com/form/claude-managed-agents.